A piano-practice coaching service runs on a platform that keeps replacing its identity token at a path on disk. Its developer wrote a watcher that notices each replacement and restarts the process with the fresh token pasted into a variable.

The watcher is unnecessary. With Workload Identity Federation, where the Anthropic SDK exchanges an identity provider's JWT for a short-lived Claude API token, the SDK can be given the path itself:

```bash
export ANTHROPIC_IDENTITY_TOKEN_FILE="/var/run/secrets/anthropic.com/token"
```

Every exchange rereads that file, so a projected token that rotates on disk is always current when it is sent.

The other variable, `ANTHROPIC_IDENTITY_TOKEN`, holds the literal JWT as a string and fits a platform that injects the token as an environment variable rather than a file. One of the two must be set, together with `ANTHROPIC_FEDERATION_RULE_ID` and `ANTHROPIC_ORGANIZATION_ID`, for direct federation from the environment to activate.